# What to check before switching off the Compliance API toggle

An organization admin in an eligible standalone Claude Console organization (one with no parent organization) is the person who enables the Compliance API, and the same role can turn it off again. Work through these points first.

1. **Confirm that the switch applies to you.** The option to turn off the **Compliance API** toggle described here is for standalone Claude Console organizations that do not have Enterprise Frontier Safeguards.

2. **Accept the gap.** The Activity Feed, the Compliance API's record of who did what and when, stops capturing ordinary activity while the API is off. Whatever goes unrecorded in that period is lost for good, and re-enabling the API does not bring it back.

3. **Know that history stays.** Events captured before the change are not deleted by turning the API off.

4. **Expect the change to be logged.** Flipping the setting in Claude Console produces an `org_compliance_api_settings_updated` activity in the feed, identifying who made the change and at what time. The disable is written even though other activity goes unrecorded while the API is off. Access Transparency events are the other exception and continue to be recorded for organizations enrolled in Access Transparency.

5. **Plan the return.** Recording picks up again as soon as the Compliance API is turned back on, and that re-enable is logged as another `org_compliance_api_settings_updated` activity.